After asking the backend for a Zoom Video SDK token, a client should receive three things: the credential itself, the moment it expires, and an echo of the join session identifier. The credential is a short-lived Video SDK JWT, and its expiry is stated as an absolute timestamp. The Zoom plugin's Video SDK Token Contract Test Spec, in Anthropic's knowledge-work-plugins repository, requires these in the response under the names `token`, `expiresAt` and `sessionName`.